**Changing only the model ID may not be enough**

A body that Claude Haiku 5.5 accepted with forced tool use is rejected when it is resent to Claude Sonnet 5.5, which doesn't allow that feature. Similar mismatches can arise from an effort level the new model lacks or from async tools it doesn't support. The ID itself must be the one used on your platform. All of this follows from how a self-written retry after a refusal is treated: the fallback model validates it like any request, including `model`, `output_config.effort` and the tools.